**Q: I assumed Claude Code cloud sessions could clone from any git URL and open a pull request there. Is that right?**

That assumption doesn't hold. For Claude Code cloud sessions, cloning a repository in an Anthropic-hosted environment requires GitHub, and creating a pull request requires GitHub too. Anthropic-hosted means the default setup, where the session runs on infrastructure Anthropic manages. Connect GitHub first so that sessions can clone your code and push branches. On Team and Enterprise plans, a self-hosted GitHub Enterprise Server instance is also supported. Code on GitLab, Bitbucket or another host can still reach a cloud session as a local bundle if you set `CCR_FORCE_BUNDLE=1`, though the session can't push its results back to that remote.